**Keeping retries out of latency numbers**

Latency in a Claude API eval should describe the model, yet a row that hit transient errors and was retried can look slow for reasons that belong to the plumbing. To strip those retries out, the analysis has to know which rows had them. The same knowledge reveals how many attempts ran compared with how many were scored, a gap that should not first surface on an invoice. Both needs are met when the runner writes the attempt count onto each row.